**Any downside to having Claude grade every output in my Claude API cost eval? It seems like the easy route.**

The judge's calls are API spend themselves, and they need approval like any other run. A model-graded judge is therefore acceptable only when nothing cheaper exists for the workload.

Try these first and take whichever is cheapest:

- Golden answers, meaning known-good outputs that you diff each result against.
- A short rubric that a person uses to score each output.
- An automated checker that confirms tests pass, JSON validates or required fields are present.

A code-generation task with a test suite, for instance, already has its checker. Bring in a model judge only when none of the three fits.